A product manager preparing a talk on when to split or combine features wanted a recent example of a company folding separate tools back into one. Her question was why Anthropic did this with Claude in September 2026.

Anthropic gave its reasons when it announced, on September 16, 2026, that Claude Cowork and chat were merging. It had built Cowork as a separate place for bigger work and Claude Design for visual work. People used both, the company said, but reported that the frustrating part was deciding where a task belonged. A second problem was that work started in one did not carry into the other. Anthropic's conclusion was, "So we stopped making you choose." By its account, Claude can now figure out what a task needs, making both tools' capabilities available from any conversation.